**Building "super-structured, high-performance prompts" for Claude**

A prompt for Claude can hold its sample cases in `<examples>` and mark reasoning and final reply with `<thinking>` and `<answer>`:

```
<examples>...</examples>
<thinking>...</thinking>
<answer>...</answer>
```

The first tag serves multishot prompting, and the other two serve chain of thought. Both are cases of combining XML tags with other prompt engineering techniques, which the July 2, 2024 Claude Cookbook guide "Retrieval augmented generation" describes in its evaluation answers as the way to "super-structured, high-performance prompts".